# Choosing how to rewind files in the Claude Agent SDK

File checkpointing records a checkpoint at each prompt that starts a turn, and the UUID of that user message is what you rewind to. It works in the Python and TypeScript SDKs for edits made through Write, Edit and NotebookEdit. The right approach depends on when you decide to undo and where you want to do it.

**You need to bail out while the agent is still working.** Use "checkpoint before risky operations". Hold a single UUID, overwrite it each time a prompt starts a turn, and when trouble appears call `rewind_files()` (Python) or `rewindFiles()` (TypeScript) and leave the loop. Files return to the last safe state, and no session ID is needed.

**You want to keep part of the work.** Use "multiple restore points" and save every checkpoint. If prompt one did a refactor and prompt two wrote tests, the second prompt's checkpoint gives you the refactor without the tests. Rewinding after the stream completes requires the session ID.

**You would rather undo from a terminal.** With the session ID and checkpoint UUID saved, the Claude Code CLI can perform the rewind. Installing Claude Code provides the `claude` executable that this route depends on.

```bash
CLAUDE_CODE_ENABLE_SDK_FILE_CHECKPOINTING=true claude -p --resume <session-id> --rewind-files <checkpoint-uuid>
```

The CLI accepts `--rewind-files` even though `claude --help` doesn't list it. On success you see `Files rewound to state at message <checkpoint-uuid>`, and the process exits without sending any prompt.

All three routes restore files only and leave the conversation intact. Subagent edits aren't tracked, and Bash changes are undone only for files that a tool such as Write or Edit had modified in the main conversation.